**Web fetch kept failing in Code sessions on our locked-down network. Was that ever fixed?**

*Our agency uses Claude for Government, and our network blocks `api.anthropic.com`. Fetching web pages from Code sessions in Claude Desktop used to fail. Do we have to unblock that host for fetches to work?*

Not for that problem. Claude for Government release 2026.09.08.1 fixed web fetch failing in Claude Desktop's Code sessions on networks that block `api.anthropic.com`. With the fix, a session stopped contacting that host before it fetches a page. Two conditions apply: the app must be Claude Desktop 1.37937.0 or later, and the fix takes effect only after a restart. If fetches still fail, check the app version and restart Claude Desktop.